The server API key of a self-hosted Claude Managed Agents server can be used to create a scheduled deployment, which runs an agent at set times. Runs of a scheduled deployment created with this key have an administrator's access. Replacing the key later doesn't end them: they carry on after the new key is in place.